**Secrets on a Helm install** of a Claude Enterprise MCP tunnel are handled in three different ways by the cleanup after a domain or ID correction:

- `tunnel-setup`: delete it if one exists.
- The old connect token Secret, whose name you recorded earlier from `tunnel.connectTokenSecret`: delete it only if you stored a new connect token.
- `mcp-tunnel`: keep it.

An install with another install name uses that name in place of `mcp-tunnel`.